**Server-side compaction for CLI users**

Server-side compaction handles the compaction of a long conversation on Anthropic's servers and requires no SDK-side integration. That makes it the route for anyone using the Claude Platform CLI. The other kind, client-side compaction, depends on a `tool_runner` helper, the SDK component that runs a tool loop and can replace history with a summary, and the CLI does not include that helper.